**Q: In Anthropic's payment skill example, I think the payment goes through first and compliance reviews it afterward. Is that the order?**

It's the reverse. The sample payment-processing skill in Anthropic's "The Complete Guide to Building Skills for Claude," which illustrates the domain-specific intelligence pattern, runs its compliance check first. It fetches transaction details, checks sanctions lists, verifies jurisdiction allowances, assesses risk level and documents the decision. Processing depends on the result:

```markdown
### Processing
IF compliance passed:
  - Call payment processing MCP tool
  - Apply appropriate fraud checks
  - Process transaction
ELSE:
  - Flag for review
  - Create compliance case
```

A payment is processed only if compliance passed; otherwise it is flagged for review and a compliance case is created. The skill also keeps an audit trail by logging all compliance checks, recording processing decisions and generating an audit report.